Editors using a newsroom data tool want to see the raw figures that Claude's script printed next to Claude's written summary. The developer had planned to ask Claude to repeat its output word for word.

That workaround is unnecessary with programmatic tool calling on the Claude API, the feature in which Claude's code calls your tools within a code execution container (tool version `code_execution_20260120` or later). A completed run produces a `code_execution_tool_result` block, and its `content` is an object of type `code_execution_result`. That object has `stdout`, holding what the code printed, plus `stderr`, `return_code` and its own `content` array. Here is a successful run, with a `return_code` of 0:

```json
{
  "type": "code_execution_tool_result",
  "tool_use_id": "srvtoolu_abc123",
  "content": {
    "type": "code_execution_result",
    "stdout": "Top region: West with $45,000 in revenue",
    "stderr": "",
    "return_code": 0,
    "content": []
  }
}
```

Read `stdout` from this object and show it beside the summary.